CPT® codes and descriptions are copyright of the American Medical Association (AMA), and CPT is a registered trademark of the AMA. Using CPT in the fraud-detection skill of Anthropic's anthropics/healthcare repository requires a valid AMA CPT license; according to the skill's reference guide, payers processing claims typically hold one. The NCCI, PFS and MCD datasets that the tool ingests carry the AMA's standard license notice. The tool does not redistribute CPT content and only reads files that users fetch under their own license.